**Setup steps in the "Agent evals" workflow**

The "Agent evals" GitHub Actions workflow, an example from Claude Academy's AI-native SDLC playbook, prepares its job for Claude Code evals in three ways. It checks out with `actions/checkout@v4` and `fetch-depth: 0`, because each eval (a graded task) starts from an older commit. It installs Claude Code globally through npm. It passes the API key from a secret as `ANTHROPIC_API_KEY`.

```yaml
steps:
  - uses: actions/checkout@v4
    with:
      fetch-depth: 0   # each eval starts from an older commit
  - run: npm install -g @anthropic-ai/claude-code
  - name: Run eval suite
    env:
      ANTHROPIC_API_KEY: ${{ secrets.ANTHROPIC_API_KEY }}
```